Step 5 of the Binder Gauntlet step catalogue (`binder-gauntlet/steps.md` in Anthropic's anthropics/life-sciences GitHub repository) is the set of in-loop checks from the `binder-gauntlet` skill. Binder Gauntlet is a guide to designing and checking de novo miniprotein binders. The skill's cheap checks include sequence composition, similarity to the target and its known partners, and liabilities. They are CPU work, run wherever Claude Code runs, and they read `designs.csv`, the merged table of candidate scores. The catalogue has them run in every selection round, and they use no GPU time.